**Q: We run a Claude job on Vertex AI once every morning with the same big system prompt. I assumed that once it's cached, it stays cached and tomorrow's run is cheaper. Right?**

That assumption doesn't hold. Claude Academy's course on Claude with Google Cloud's Vertex AI gives the prompt cache a lifetime of 5 minutes. The work stored by this morning's request will be long gone before tomorrow's run, so a lone daily request would have nothing to read.

Because of that short lifetime, prompt caching is only useful when you send the same content repeatedly. Real applications do that very frequently: system prompts and tool definitions rarely change from one request to the next. If your morning job makes many calls close together that share the prompt, the follow-up calls can read from the cache.